**I'm the infra engineer, not an org admin. Can I finish the OAuth sign-in setup for a tunneled MCP server in Claude Enterprise on my own?**

Only if you also hold the right role. Adding the MCP server's connector takes an Owner, meaning either an Owner or the Primary Owner, so line one up early.

Two other things have to be in place. First, you need a running MCP tunnel, set up with Helm or with Docker Compose, whose configuration you can edit and which has a route to the MCP server. Second, you need the metadata of the OAuth authorization server (your identity provider). It's usually served at one of these paths:

```
/.well-known/oauth-authorization-server
/.well-known/openid-configuration
```